**Which app do people use Claude in?**

Tomás plans training at a consultancy and wants a chart that splits Claude activity among spreadsheets, documents, presentations and email. An analyst has been guessing the application from file extensions in document links.

Office agents already label their telemetry for this purpose. When a Claude Enterprise organization or a direct provider deployment (Amazon Bedrock, Google Vertex AI or a gateway) exports traces to a custom OpenTelemetry collector, every span, meaning each recorded operation, includes two labels. They identify the Office application and the platform, and they are intended as the primary dimensions for filtering and dashboards.

| Label | Values |
| --- | --- |
| `agent.surface` | `sheet` (Excel), `doc` (Word), `slide` (PowerPoint), `mail` (Outlook) |
| `agent.vendor` | `m` (Microsoft) |

The analyst groups the chart by `agent.surface`. A panel for Outlook alone filters on the value `mail`, and a PowerPoint panel filters on `slide`.